Marta maintains the backend of an online booking service, and her security colleague has asked whether any tool can take a suspected weakness further than a warning and get close to a fix. She wants to know what would land on her desk.

Anthropic's Claude Security works in three steps. It scans a codebase the way a security researcher would. It then validates each finding before that finding reaches the security team. Finally, it generates a targeted patch, meaning a proposed code change aimed at that finding.

For Marta, the last step matters most: the patch can be opened and worked through in Claude Code. Her colleague would receive a finding that Claude Security has already validated, and Marta would have a patch to open in Claude Code and work through on the way to a merged fix.